Migrated dispatch code in a radio station's scheduling bot looks for an `action` key in Claude's arguments and finds nothing. It also captures the desktop when the web page was wanted.

With `computer_toolset_20260801` and `browser_toolset_20260801` on the Messages API, each member is its own tool. The `tool_use` block carries the member in `name` and the toolset in `toolset_name`, which is `computer` or `browser`. The `input` holds that member's parameters and has no `action` field.

The dispatcher should route on the pair, so that `browser` plus `screenshot` and `computer` plus `screenshot` reach different handlers. The pair matters because both toolsets share names like that one, and a custom tool might reuse a member's name too.

Only member results echo `toolset_name`. When several member calls arrive in one turn, they form a batch action, and the bot runs them in order.